A nurse educator has pasted two pages of exported context from her old AI assistant into Claude's memory import text box. She wonders whether Claude will save it as one big document and how she can check the result.

In Claude's new memory experience (marked by Settings > Memory or a "Generate memory from chats" setting), clicking "Add to memory" submits the text. Claude then extracts key information and stores it as individual memory entries, which she can review in the memory panel. The updated memory appears shortly after the import completes.

Reviewing the entries is worthwhile because memory imports are experimental and still in active development, and Claude may not always successfully incorporate imported memories. The import runs on the web and Claude Desktop, for Free, Pro, Max, Ultra, Team and Enterprise plans.